**Decision guide: when do you need the Claude desktop app in unified Claude?**

Unified Claude, the merged chat and Cowork experience in Claude Enterprise, runs tasks in the cloud. Some work still depends on your own computer. Use these questions to decide which device fits.

**Do you want to follow or continue a task that is already running?**
Web or mobile will do, if your organization allows it. A task begun on desktop can be checked or picked up from either one after you walk away.

**Does the work involve a folder or application on your computer?**
Use the Claude desktop app. Local folders and applications remain available through it, on the condition that your organization permits this access.

**Does the work rely on a connector, skill or plugin?**
The ones you had before the move come with you. Find out whether the tool is a local one, because some local tools need the Claude desktop app open on your computer.

**Will Claude need your approval along the way?**
That depends on where the action happens. By default, Claude works on files and code inside its cloud workspace on its own. For most actions outside that workspace, it asks first. Your organization decides whether you can change this default.

| Need | Where |
|---|---|
| Check on or pick up a cloud task | Web or mobile, if allowed |
| Local folders and applications | Claude desktop app, if allowed |
| Some local tools | Claude desktop app, kept open |

On any device, you review what Claude produces before you use it or share it.